**Adapting a sample study diagram to a specific trial**

Investigators drawing an overview of their study design may need to add study arms, add visits or change how participants are assigned to study groups. These are the kinds of revisions expected when starting from the flow diagram, process diagram or timeline diagram offered as examples, all three with a randomized controlled trial as the illustrative case. One format may suit a given study better than another, and whichever is chosen must be customized. The three examples belong to Section 1.2 Schema of the NIH/FDA clinical trial protocol template, a file in the clinical-trial-protocol skill of Anthropic's anthropics/healthcare repository.